`allowed_domains` and `blocked_domains` restrict `web_search` or `web_fetch` individually in Claude Managed Agents (beta), and `enabled: false` turns either tool off. All three are set per tool in the agent toolset, not in the environment. They are the means of control where the environment imposes no limit, namely self-hosted environments and those with `unrestricted` networking. They work in both environment types, self-hosted or not.